A solo developer wants Claude to query the MCP server behind his greenhouse-monitoring dashboard. He has no Workload Identity Federation rule configured and is comfortable making certificates on the command line.

Manual credential provisioning, known as the manual flow, suits him. For MCP tunnels on Claude Platform (research preview), he performs these steps himself:

1. Copy the tunnel token, which authenticates the outbound connection, from the Claude Console.
2. Generate a certificate authority (CA) and a server certificate, for example with `openssl`.
3. Register the CA in the Console.
4. Supply the token and certificate as secrets to the tunnel stack, the proxy and cloudflared containers in his network.

No setup component, the binary that automates these steps under programmatic access, runs in this mode.